**Q: I've got an Admin API key, so I assumed I could use it to create service accounts on the Claude API. Is that right?**

No. The Create Service Account endpoint, `POST /v1/organizations/service_accounts`, does not accept Admin API keys. It requires an OAuth access token that carries the `org:admin` scope. You can get such a token in two ways. One is to log in with this command:

```bash
ant auth login --scope org:admin
```

The other is to obtain the token through a workload identity federation rule. Pass the token in the `Authorization: Bearer` header. If the service account you are creating should have the `admin` role, you may need an interactive credential, meaning a user OAuth token or a Console session.